Three jobs sit on the whiteboard of a property-management company planning a maintenance agent: search through lease files, use a calendar service that already has an MCP (Model Context Protocol) server, and dispatch a plumber through the company's private scheduling code. The developer wonders whether all three are wired up the same way.

In Claude Managed Agents they map to three kinds of tools, which differ in who runs them. File searching belongs to the prebuilt Claude Agent tools, `agent_toolset_20260401`, which Anthropic runs on the session's container in `cloud` environments; in `self_hosted` environments the developer's worker runs the file and bash tools. The calendar fits MCP tools, `mcp_toolset`, run by Anthropic's orchestration layer. Dispatching the plumber is a custom tool: the company's own application handles the call and returns the result.